**Encryption key** is the setting on the Claude Console's Data retention page (https://platform.claude.com/data-controls/retention) where you attach a customer-managed key (CMEK), a key you hold for Anthropic to encrypt your data with. The key must first be created in your key management service and registered with Anthropic. Select the workspace at the top of the page, pick the key under **Encryption key**, and save. Repeat this for each workspace that will use the key.